"Anthropic Education Report: How people check Claude's work" is a report in Claude Academy's "Collaborating with AI" collection. For it, Anthropic asked 129 Claude Academy participants what discernment looks like when they work with Claude. Discernment is one of the four Ds of the AI Fluency framework, along with Delegation, Description, and Diligence.